A developer at a language school has written separate pieces of a program that should sit in online lessons and capture the audio, but she doesn't know what order to run them in.

The Meeting SDK Bot (Linux) guide in the Zoom plugin, part of the partner-built section of anthropics/knowledge-work-plugins, gives a complete resilient bot example in C++. Its `main()` runs eight steps:

1. Load the configuration.
2. Initialize the Meeting SDK.
3. Authenticate the SDK with a JWT.
4. Fetch the meeting info and an OBF token, which lets the bot join "on behalf of" a user, from the REST API.
5. Join the meeting with retry.
6. Let SDK callbacks handle `StartRawRecording`, subscription and reconnection.
7. Call `bot.runEventLoop()` to keep running until the meeting ends.
8. Clean up.

The join comes after the fetch because it needs the meeting number, password and OBF token.